**Dropped empty thinking blocks and changed MCP tool lists**

An application that strips empty thinking blocks from its history, or that connects to an MCP server whose tool list changes mid-conversation, can be rejected by Claude Opus 5.6 without anyone deliberately editing a message. Either event can count as altering what came before a thinking block, which the Messages API answers by default with the "bound to a different conversation" 400 error. Updates to tools or the system prompt trigger the same check on earlier turns, so new conversations are the place to roll them out.